**Q: Our campaign exports are a disaster: different formats, names spelled inconsistently, blank fields all over. How much cleanup should I do before sending them to Claude?**

Upload them as they are. Claude handles messy data, including mixed formats, inconsistent naming and incomplete fields, so perfect formatting is not a prerequisite for a campaign performance analysis. The better use of your time is collecting comprehensive information from several channels, such as social, search and email. Gather the files, attach them with the (+) button in the chat bar or by dragging them into the chat box area, and ask Claude for the analysis.